**Which stream event tells me that one tool call is complete?**

*Terse asker:* Streaming a Claude API response with three tool calls in it. How do I know call one is done so I can fire it?

*Answer:* Watch for `content_block_stop`. In a streamed response, each tool call closes with its own event of that type, so your agent loop can launch that tool while the remaining output is still arriving. Three conditions apply. The tool must be read-only and independent of the other calls. Its parsed input must pass validation against the tool's schema before you launch it. And the result is provisional: keep it only if the response finishes with the stop reason `tool_use`, and throw it away on any other stop reason.